A newly hired engineer at a media company inherits a long list of API keys for Claude. Some belong to a headline-suggestion tool, some to an archive-tagging job, and some to test setups. He cannot easily tell which keys, usage numbers and settings go together, and he wants the arrangement to mirror how the teams actually work.

Anthropic's Workspaces, added to the Anthropic API Console on September 10, 2024, let developers group related resources. A Workspace is a separate environment in the Console, and API keys, usage data and settings can be organized into these logical groups to align with projects or environments. He could make one Workspace for the headline tool and another for archive tagging, or divide by development, staging and production instead.